A help desk technician gets an odd report. One skill's file server has been down since noon, and some Word users still have the skill while others lost it after reopening Claude.

In Claude for M365 deployed through third-party platforms, a skill from the bootstrap endpoint that fails to load keeps the copy the pane already had, until a later load succeeds. That copy lives only in memory. If the pane reloads while the file still fails, the skill is missing until it loads.

For each failed skill, the add-in sends the warning log record `Bootstrap skill failed to load` to the organization's OpenTelemetry collector. The record doesn't name the skill. Its `reason` holds one of a fixed set of values, such as `http_error`, `TimeoutError`, or `sha256_mismatch`, whereas earlier add-in versions sent the error's text. The technician can read `reason` to learn the type of failure.